# Self-test: will this Claude `thinking` configuration be accepted?

Each item pairs a Claude model with a `thinking` value and, where it matters, an effort level (`output_config.effort`, which sets how much work goes into the response). Decide whether the Messages API accepts the request or returns a 400 error.

1. Claude Sonnet 5.5, `{"type": "between_tools"}`, effort `medium`
2. Claude Sonnet 5.5, `{"type": "between_tools"}`, effort `max`
3. Claude Sonnet 5.6, `{"type": "between_tools"}`, effort `low`
4. Claude Opus 5, `{"type": "disabled"}`, effort `xhigh`
5. Claude Sonnet 5, `{"type": "disabled"}`, effort `max`
6. Claude Fable 5.1, `{"type": "disabled"}`
7. Claude Mythos Preview, `{"type": "enabled", "budget_tokens": 6000}`
8. Claude Mythos Preview, `{"type": "disabled"}`

## Answers

1. Accepted. This type turns off up-front thinking, progress updates come back with text, and it takes no other fields.
2. Error. Sonnet 5.5 allows it only at `low`, `medium` or `high`.
3. Error. No model besides Sonnet 5.5 accepts `"between_tools"`.
4. Error. Opus 5 and Haiku 5.5 think adaptively by default and accept `"disabled"` only at `high` or lower.
5. Accepted. Sonnet 5, also adaptive by default, has no such effort limit. Sonnet 5, Opus 5 and Haiku 5.5 all reject `"enabled"`.
6. Error. Fable 5.1 rejects both `"disabled"` and `"enabled"`, as do Fable 5.2, Fable 5, Mythos 5.2, Mythos 5.1, Mythos 5, Opus 5.6, Opus 5.5, Sonnet 5.6 and Sonnet 5.5. These models use adaptive thinking when the field is left out, and they accept `"adaptive"`.
7. Accepted as extended thinking. Mythos Preview defaults to adaptive thinking and accepts `"adaptive"`, which is the type to prefer.
8. Error. Mythos Preview does not accept `"disabled"`.